**Our identity provider can sign with EdDSA. It's asymmetric, so Claude Platform OAuth should take it, right?**

Being asymmetric isn't the test. Claude Platform OAuth (beta) accepts client assertions, the JWTs that authenticate your app, signed with one of nine listed algorithms:

- `RS256`, `RS384`, `RS512`
- `ES256`, `ES384`, `ES512`
- `PS256`, `PS384`, `PS512`

This is the same list as in the Workload Identity Federation reference. `auth.claude.com` rejects every other algorithm, and EdDSA isn't among the nine. The HMAC algorithms (`HS256`, `HS384`, `HS512`) and `none` are rejected as well. Have your identity provider sign these assertions with one of the `RS`, `ES` or `PS` options.